**Why an organization's members may not have Claude Science yet**

Two conditions decide whether people in an organization can do Claude Science work in Claude now that the separate app is gone. The feature must be available for that organization, and an admin must have switched it on. Until both are true, members have no fallback, because access to the standalone Claude Science app ended on December 16, 2026 (January 8, 2027 for Enterprise). Those end dates applied whether or not Claude Science (beta) in Claude had reached the organization.